**How responsibility is divided in Claude Models on Google Cloud (Anthropic managed)**

Two companies stand behind this offering. Anthropic runs the Claude API that serves the requests, while Google Cloud handles access and billing for the customer's project. Support follows the same line: Google Cloud Support is responsible for the Google Cloud account, access, and billing, and Anthropic Support is responsible for Claude itself.

The commercial side lives in Google Cloud Marketplace, at https://console.cloud.google.com/marketplace. A customer first subscribes there through the **Claude Models on Google Cloud (Anthropic managed)** listing, which requires permission to purchase in Marketplace on the billing account. Marketplace is also where the customer later manages the subscription and its billing.

The technical side belongs to Anthropic. "Claude itself" includes three kinds of topic: the models, API errors, and rate limits. A developer with a question in any of these areas uses Anthropic Support, and the article at https://support.claude.com/en/articles/9015913-how-to-get-support explains how to get that help.

Model lifecycle is part of the Anthropic side too. As safer and more capable Claude models launch, Anthropic regularly retires older ones. It publishes every API deprecation, together with the model it recommends as a replacement, at https://platform.claude.com/docs/en/about-claude/model-deprecations.

In practice, a finance analyst who looks after the subscription works in Google Cloud Marketplace and deals with Google Cloud Support. An engineer who wants to know whether a model is deprecated, and what to move to, reads Anthropic's deprecation list and takes model questions to Anthropic Support.